An administrator at a retail chain, Sofia, put her company's Claude Code plugin list in the claude.ai admin console. An older policy file with unrelated rules still sits on every laptop. She wonders which of the two Claude Code follows, and whether the file needs the plugin list too.

Both are sources of managed settings, the organization-wide policy for Claude Code. By default, Claude Code reads most keys from a single managed source, chosen by rank:

1. Server-managed settings
2. MDM policies
3. The `managed-settings.json` file

Sofia's console settings rank highest, ahead of the file. A session can nevertheless run without the server-managed settings, and that is the reason to set the plugin keys in every source that an organization deploys. Sofia should add `extraKnownMarketplaces` and `enabledPlugins` to the laptops' `managed-settings.json` as well as to the server-managed JSON.